**Q: My parser expects `source` to be the string "custom" when I fetch a skill from the Claude API. I also see `type` twice. Did I misread something?**

You did on `source`. In the example response of Get Skill (`GET /v1/skills/{skill_id}`), `source` is an object, `{"type": "custom"}`, which explains the second `type`. The top-level `type` is `"skill"`, while `source.type` is `"custom"`:

```json
{
  "id": "skill_01JAbcdefghijklmnopqrstuvw",
  "created_at": "2024-10-30T23:58:27.427722Z",
  "source": { "type": "custom" },
  "type": "skill",
  "updated_at": "2024-10-30T23:58:27.427722Z"
}
```

This excerpt omits `display_name` and `latest_version_id`. When parsing `created_at` and `updated_at`, expect timestamp strings like `2024-10-30T23:58:27.427722Z`, with fractional seconds. The sample ID is `skill_01JAbcdefghijklmnopqrstuvw`, though ID format and length may change over time.